An attorney at a biotech startup has a candid internal memo about a dispute with a former collaborator. It mixes solid facts with a rumor, her worries about a weak clause, and notes from earlier talks about a deal. She wants none of the sensitive material to reach the letter.

The privilege-filters question in the `/demand-intake` skill, part of Anthropic's claude-for-legal litigation-legal plugin, asks what in the internal analysis must not appear. It is question 13, asked for material demands or with `--full`, and it names four kinds of material: facts that haven't been verified, doubts about the case, strategic reasoning, and prior settlement discussions.

The skill warns that "A single badly-worded sentence can waive privilege on related analysis" and says to be explicit about what stays out. Her list goes under Privilege filters in the intake file, which the demand-draft skill reads.